**Q: We're tight on budget. The Claude Code Migration Kit's own first run skipped the per-file adversarial review, so production can skip it too, yes?**

A: No. The run notes say a production run must not skip it. Run 1 (toml 0.10.2, Python to TypeScript, 2026-06-10) dropped Step 3's pass of two adversarial reviewers per file for budget reasons and relied on implementer, in-loop tsc and parity only. The cross-file type conflict that reviewers would have caught landed in the compile step instead. That was cheap with tsc, which takes seconds, but the notes say it would be expensive in a cargo-class target. They call the outcome the run's strongest evidence that the review stage earns its cost.